The runbook for a mapping company's tile-labeling agents has an empty chapter titled "the queue." The agents use a self-hosted environment on Claude Platform, and the on-call staff need shell commands to keep its work queue moving and to see how it is doing.

The Anthropic CLI (`ant`) offers two command groups that drive and monitor that queue. One is `ant beta:worker`, with the actions `poll` and `run`. The other is `ant beta:environments:work`, with the actions `stats` and `stop`. Both are beta, and their `beta:` prefix makes `ant` send the right `anthropic-beta` header without help.

To fill in the chapter, the author prints each action's flags:

```sh
ant beta:worker poll --help
ant beta:worker run --help
ant beta:environments:work stats --help
ant beta:environments:work stop --help
```